A time limit on a Claude workload can apply to each call or to a whole job, and the latency measure changes accordingly. When software makes a call and needs the answer by a deadline, what usually matters is the complete call's duration at a high percentile, set against the deadline. When the limit is the point by which all the work must be done, what usually matters is total wall-clock time at production's concurrency. `/claude-api latency-optimize` names these cases "a machine caller with a deadline" and "a job with a finish time".